**Q: I'm brand new to the Claude API and have a client set up in Go. What does the call that actually asks Claude a question look like?**

In the Anthropic Go SDK, you call `client.Messages.New`. The first argument is a context, and the second is an `anthropic.MessageNewParams` struct holding the model, the token limit and the messages. It returns two values, the message and an error:

```go
message, err := client.Messages.New(context.TODO(), anthropic.MessageNewParams{
	MaxTokens: 1024,
	Messages: []anthropic.MessageParam{
		anthropic.NewUserMessage(anthropic.NewTextBlock("What is a quaternion?")),
	},
	Model: anthropic.ModelClaudeOpus5_6,
})
if err != nil {
	panic(err.Error())
}
```

Here `anthropic.NewTextBlock` wraps your question as a content block, and `anthropic.NewUserMessage` turns it into a user turn. Check `err` before reading `message`.